Repositories split into packages sometimes keep a set of skills inside each package folder. When such a repository is mounted on a Claude Managed Agents (beta) session, the agent isn't told about those skills as the session begins. They may come up later, if the agent's work leads it to read files in that part of the tree. The start-of-session announcement covers just one place, the `.claude/skills` directory at the repository root.